If Claude Haiku 4.5 thinks before replying even to a one-line lookup, and does so again at the start of the next assistant turn, look at the request's `thinking` parameter. A type of `"enabled"` with `budget_tokens` produces thinking at the beginning of every turn, hard request or not. The resulting thinking blocks are summarized, signed and billed as they are for any thinking in the Claude API. This behavior belongs to extended thinking, a deprecated feature for earlier models.